In agentic flows on the Claude API, a model sometimes stops without having finished, and the work can be picked up again. An application that treated every stop as final would miss this case. The response identifies it in the `stop_reason` field, which states why generation ended: a resumable pause of this kind is reported with the value `pause_turn`.